**Checklist: bringing an MCP tunnel host back after a reboot**

Use this list when a VM running the Docker Compose stack for MCP tunnels on Claude Platform (research preview) has restarted. The stack includes the `cloudflared` container, which takes the tunnel token from `TUNNEL_TOKEN`, and a proxy that routes subdomains to your MCP servers.

1. **Export the token again.** The compose file takes `TUNNEL_TOKEN` from the host environment and has no fallback value. A reboot or a new shell means repeating the export. If the tunnel uses programmatic access (the setup component authenticates through Workload Identity Federation), read the token from disk inside `mcp-tunnel/`:

   ```bash
   export TUNNEL_TOKEN=$(sudo cat data/tunnel-token)
   ```

   In the manual flow, export the value copied from the Claude Console.

2. **Ask whether the token was rotated.** This step applies to tunnels without programmatic access. The **Rotate token** button on the tunnel detail page invalidates the current token the moment it is clicked. A host whose cloudflared restarts with the old token, through a reboot or a crash, cannot reconnect. Set the new `TUNNEL_TOKEN`, run `docker compose up -d cloudflared`, and do the same promptly on every other host.

3. **Test from Anthropic's side.** The end-to-end check is a call to one of your upstream MCP servers that originates with Anthropic. When the `echo` route points at the sample MCP server, the routed URL is `https://echo.<your-tunnel-domain>/mcp`.

4. **Know where the server gets used.** An upstream MCP server reached through the tunnel can be attached to a Managed Agent or to the Messages API.